**Decision guide: which tier does a requirement belong in?**

When a business owner names something they want in a hire, the hiring-screener skill in Anthropic's Small Business plugin places it in one of three tiers of the rubric, the list of what the job requires. The skill treats the choice of tier as more important than the wording.

**Should its absence rule a person out?** If so, it is a must-have. Typical cases are a license the work legally requires, a clean driving record when the role involves driving, and availability for the actual shift. The skill asks for a short and honest list of three or four. A longer list deserves a second look, because a must-have that is really a nice-to-have narrows the field without reason and, the skill says, disproportionately screens out good candidates from non-traditional paths.

**Does it separate stronger candidates from weaker ones?** Then it is a should-have. This tier holds the real differentiators, which are weighted and scored to produce the ranking. The skill's examples are years doing comparable work, specific systems or equipment, scale handled, and supervisory experience where the role includes it.

**Would it be welcome but not needed?** That makes it a nice-to-have, which adds a small positive weight and is never disqualifying.

**Is it "Culture fit"?** In that form it belongs in no tier. The skill says the phrase is not a criterion and describes it as "the place unexamined preference hides." What goes into the rubric instead is whatever the owner actually means, stated as behavior. The skill's example of such a restatement is "Has worked in a small team without a dispatcher, self-directed on route."